The Trussi AI plugin, which connects the Trussi roofing CRM (customer relationship management system) to Claude, shows three tools with "create" in their names on its Claude marketplace listing. A tool is a named operation that the plugin makes available to Claude. The three cover calendar events, comments and quotes:

```
trussi_create_calendar_event
trussi_create_comment
trussi_create_quote
```